`max_tokens`, as a Messages API `stop_reason`, means that Claude's reply was cut off. The Python "Build an MCP client" tutorial for the Model Context Protocol (MCP Python SDK 2.4.0 or higher, model `claude-haiku-5-5`) reacts by showing whatever text arrived, adding the note "[Reply cut off at the max_tokens limit]", and leaving the loop. The truncated reply is never appended to `self.messages`, the conversation history.

```python
final_text.extend(content.text for content in response.content if content.type == "text")

if response.stop_reason == "max_tokens":
    final_text.append("[Reply cut off at the max_tokens limit]")
    break
```